Priya maintains a logistics backend and wonders how much she must set up before Claude Code is useful. For most coding tasks, the answer is nothing extra. Claude Code pairs a model that reasons about code with built-in tools for file operations, search, execution, and web access, and those tools cover most coding work.

Her remaining wishes go beyond that: Claude should know her team's habits, reach her database, and lint after edits. These belong to the extension layer, the features added to customize what Claude knows, connect it to external services, and automate workflows. The layer consists of CLAUDE.md, output styles, skills, code intelligence, MCP, subagents, dynamic workflows, cross-session messaging, hooks, plugins, and marketplaces. In her case, CLAUDE.md holds the habits, MCP reaches the database, and a hook runs the linter.